**The division of roles in the Claude Platform on AWS**

The Claude Platform on AWS, which Anthropic made generally available on May 11, 2026, combines a service run by Anthropic with account mechanisms supplied through AWS. It gives AWS customers the full set of Claude Platform features, while authentication, billing and commitment retirement (the retiring of charges against a customer's existing commitments) go through AWS.

On the AWS side are identity and audit. Authentication runs through AWS IAM, and CloudTrail carries the audit logging. Customers bring the AWS credentials and IAM policies they already have, and as a result their teams keep working inside tools and permissions they already manage.

Operation of the service belongs to Anthropic, and data is processed outside the AWS boundary. Using AWS credentials to sign in therefore does not mean that processing takes place within that boundary. Anthropic describes the arrangement as a first-of-its-kind offering for the company, one that delivers all native Claude API features from day one, and considers it a good option for companies wanting the full Claude Platform experience.

Anthropic also supplies the development environment. Customers of the Claude Platform on AWS can use the Claude Console, where developers build and test with Claude. The Console provides management for agents, skills, environments, vaults and observability tools, among other things.